# Chart values or Compose files: where a Claude Enterprise tunnel change goes

A Claude Enterprise MCP tunnel reaches each internal MCP server through a route, a name mapped to the server's URL. The file that you edit depends on how the tunnel stack was deployed.

| Item | Helm, Argo CD, `kubectl apply` | Docker Compose |
| --- | --- | --- |
| Route | `gateway.config.routes` in chart values | `routes` in `config/mcp-proxy.yaml` |
| Route name for the tunnel client | No separate step | `servers` in `config/tunnel-client.yaml` |
| Proxy settings | Under `gateway.config` | `config/mcp-proxy.yaml` |

On Compose, the second file takes an entry such as this one:

```yaml
servers:
  - name: docs
```

Setting names are written with dots, and each dot stands for one level of nesting. In chart values, `upstream.tls.include_system_cas` becomes:

```yaml
gateway:
  config:
    upstream:
      tls:
        include_system_cas: true
```

On Compose, the same `upstream` block goes in `config/mcp-proxy.yaml`. If an `upstream` key is already there, add to it instead of writing a second one. One set of proxy settings serves all routes, so an edit made for a new server has to preserve whatever the older servers depend on.

The setting shown above is the right one for an `https://` route whose certificate comes from a public certificate authority (CA), or from a CA that you added to the proxy's image. Any other private CA calls for `upstream.tls.ca_file` instead. Its value points to a bundle that contains the CA and is mounted in the proxy's container. CAs that the bundle already holds stay in it.